**`tool_choice` changes invalidate cached messages**

`tool_choice`, which tells Claude whether a tool call is optional, required or blocked, affects prompt caching in the Messages API whenever its value differs between requests. The change invalidates the cached messages. Two other parts of the prompt survive it: the tool definitions and the system prompt stay cached. The parameter appears as `toolChoice` in Java and PHP and as `ToolChoice` in C# and Go.